A graduate student has a folder of long interview transcripts that he wants to convert into embeddings, the numerical vectors used to compare texts, with Voyage AI's `voyage-2` model. Before sending anything, he wants to know how large each transcript is in the units that the model's limits use.

Those units are tokens, and the `voyageai` Python package can count them before a string is embedded. The Claude Cookbooks embeddings guide shows the call: create a client, then pass the text inside a list to `count_tokens`.

```python
import voyageai

vo = voyageai.Client()
total_tokens = vo.count_tokens(["Sample text"])
```

The client automatically reads the `VOYAGE_API_KEY` environment variable. He can compare his counts with the figures that the guide gives for `voyage-2`: a context length of 4000, and at most 320K total tokens in the list passed to `embed()`.